**Average spend is fine for us. It's the occasional monster run from our Claude Fable 5 browsing agent that hurts. Would delegating to a cheaper worker help with those outliers?**

It did on routine problems in Anthropic's test. On 10 problems from the BrowseComp browsing benchmark that Claude Fable 5 reliably solved alone, Anthropic compared it with an orchestrator setup, in which Claude Fable 5 delegated to one Claude Sonnet 5 worker.

| Per-run cost | Orchestrator with worker | Claude Fable 5 alone |
| --- | --- | --- |
| 90th percentile | $12 USD | $33 USD |
| Most expensive run | $42 USD | $84 USD |

Delegation cost about a third as much at the 90th percentile and half as much at the maximum. The $84 USD solo run also got its answer wrong. Delegated figures carry a measurement band of about 20%.